**Previewing an event before it is finished**

To show output from a Managed Agents session while it is still being generated, a client can ask the Claude API's beta event stream for previews. These arrive as `event_start` and `event_delta` messages ahead of the completed event, on the connection that requested them. Delivery of previews is best-effort, and the full content is found in the final event once that event is produced. The query parameter that turns previews on is `event_deltas[]`:

```
GET /v1/sessions/{session_id}/events/stream?event_deltas[]=agent.message
```